**We've shared a lot of Cowork plugins internally, and I suspect some are dead weight by now. How often should we go through them, and what should we check?**

Set a regular review rhythm. Quarterly is a reasonable starting point for shared Claude Cowork plugins. In each review, look at three things:

- what's installed
- what's actually getting used
- what's gone stale

Then act on the findings. Retire the plugins that nobody runs, and amend the ones where people have identified opportunities for improvement. Each plugin's named owner decides when to update or retire it, and any amendment should pass the evals before it is published to everyone.